The Usage and Cost API, the legacy usage and cost reporting API for Claude Console organizations, does not accept API keys scoped to a single workspace. Workspace keys fall under this restriction. A personal key or a service account key does work when it is scoped to the organization. Such a key has the permissions of the user or service account that it belongs to.